Testing an Agent Skill one eval after another can take a long time, and context that builds up along the way can leak from one run into the next. Anthropic's answer is to hand the tests to independent agents working at the same time, each starting from a clean context and recording separate token and timing metrics. Anthropic sums up the result as "Faster results, no cross-contamination." The feature is skill-creator's multi-agent support.